**Q: When the MCP tunnel chart's daily certificate job runs, does it call Anthropic's Tunnels API? I'm working out which identities need federation.**

It doesn't. The certificate-renewal CronJob in a programmatic-access Helm install renews the server certificate locally, as needed. Its only requirement is Kubernetes RBAC, and the chart grants that.

The chart uses two ServiceAccounts, both named from the Helm `fullname`. One belongs to the setup component, which authenticates through Workload Identity Federation, so your federation rule must cover it. With release and namespace both `mcp-tunnel`, it is called `mcp-tunnel-setup`. The other belongs to the renewal CronJob, and the rule doesn't need to include it. MCP tunnels on Claude Platform are a research preview available by request.